**I'm writing a notebook for the Skills Cookbook, and I worry people will think it hung while Claude builds a spreadsheet. Is there a convention for that?**

There is. The guide `skills/CLAUDE.md` in anthropics/claude-cookbooks recognizes the problem: creating files with Skills takes longer than typical API calls, so users may think the cell is frozen. Its solution is to put clear timing expectations before each file creation cell, such as this Markdown note:

```markdown
**⏱️ Note**: Excel generation typically takes 1-2 minutes.
Be patient - the cell will show [*] while running!
```

The guide also asks authors to keep examples simple and focused.